# Four mistaken beliefs about shrinking a Claude agent's context

**"Clearing old tool results after every step keeps costs lowest."**
Context editing on the Claude API removes stale tool results, but every clear triggers a cache write, meaning that part of the prompt is stored in the cache again instead of being read from it. A few large batches are the recommended pattern.

**"My own code can shorten old search results safely."**
That depends on the model. Anthropic tested a prune, a short function in an agent's code that reduced any search result above 2,000 characters to a one-line extract at each task boundary. Don't use it on models with preserved thinking, a group that includes Claude Haiku 5.5, Claude Sonnet 5.5, Claude Opus 5.5 and Claude Fable 5.2. There, changing an earlier turn such as a tool result invalidates the thinking blocks that follow it, and a 400 error can result.

**"Thinking blocks from past turns are dead weight, so dropping them saves money."**
On those same models with preserved thinking, the opposite can happen. Removing thinking blocks from assistant turns can cause the request to fail or can increase output tokens. Return each assistant turn exactly as it arrived. Turns kept after a compaction's summary are the exception and have their own rules.

**"Deferring an MCP toolset is a single switch with nothing else to set."**
The switch exists: `default_config: {defer_loading: true}` on the MCP connector defers a server's toolset so that definitions load on demand. On an earlier model, Anthropic applied it to a public GitHub MCP server, and the run cost dropped at equal accuracy. The request also needs a tool search tool, because in the runs that deferred the toolset without one, the server's tools were never called.